# Which knobs are safe to turn mid-conversation? A comparison for Go and C# developers

Go and C# clients of the Claude API expose the `tool_choice` parameter as `ToolChoice` (Java and PHP use `toolChoice`). Developers often want to adjust it, or the effort level in `output_config.effort`, from turn to turn. Two separate things can be affected: the prompt cache, ordered `tools` → `system` → `messages`, and, on models with preserved thinking, the validity of thinking blocks sent back in later requests.

| Change | Prompt cache effect | Thinking blocks (models with preserved thinking) |
| --- | --- | --- |
| `ToolChoice` | Messages cache invalidated | Stay valid |
| `output_config.effort` | Can invalidate the messages cache; on some models also tool and system caches | Stay valid |
| Modifying a tool definition | Tools, system and messages caches invalidated | Blocks after the edit invalidated; 400 error possible |

The first two rows can cost cache hits without endangering thinking blocks. For `ToolChoice`, consider setting cache breakpoints ahead of the point where the value starts to vary. For effort, a client that writes the default value explicitly behaves the same as one that omits the field, so switching between those two forms is not a change.

The third row differs in kind. Tool definitions lead the prefix, so modifying one takes down everything behind it. A request that then includes the invalidated thinking blocks can be rejected with a 400 error. When the tools really must change partway through, make the change by appending a message.